A curl request that pauses an agent with an `Authorization: Bearer` header needs a token value that you can see and copy. On a self-hosted Claude Managed Agents server with single sign-on, that value comes from logging in at the terminal. Point the login at the server's `https://` address or, alternatively, at a port forward to `127.0.0.1`. To have the terminal login command output the token, include the flag `-print-env` when you run it.